In a first draft for a language school's lesson-planning agent, a developer replaced the hostname in every field of the login server's discovery document, including the one that teachers' browsers visit. The school's server has a source-IP allowlist, and the goal is to let Anthropic's back end in without changing it.

For OAuth over MCP tunnels on Claude Platform (research preview), the metadata is split. `authorization_endpoint` keeps the existing allowlisted hostname, and the issuer, token and registration URLs use the tunnel. Serve this at `/.well-known/oauth-authorization-server`:

```json
{
  "issuer": "https://auth.<tunnel-domain>",
  "authorization_endpoint": "https://<your-allowlisted-host>/authorize",
  "token_endpoint": "https://auth.<tunnel-domain>/token",
  "registration_endpoint": "https://auth.<tunnel-domain>/register",
  "code_challenge_methods_supported": ["S256"]
}
```

The setup also needs an `auth` entry in the tunnel proxy's `routes`, followed by a proxy restart, and an MCP server that references the tunnel hostname as its authorization server.